Anyone who contributes to the Anthropic SDK for TypeScript accepts a licensing term by doing so. The closing part of the contributing guide in the anthropic-sdk-typescript repository reads: "By contributing to this repository, you agree that your contributions are licensed under the Apache License, Version 2.0", followed by a pointer to the file named `LICENSE`.